A database administrator, Noor, has a migration sub-agent whose header approves schema commands. That felt safe, because the approval only applied after someone started the sub-agent. She now plans to relocate it, since Claude Desktop 19.9903.1 or later, in **Auto mode**, doesn't let a hook in the header of a skill, slash command, or sub-agent (the `hooks` key of the frontmatter) approve a tool call.

Her first step is to check exactly what the hook approves. Once it lives in the plugin's `hooks` directory or in a settings file on the host, it runs in every session that loads it, not only after the skill or sub-agent starts. In Noor's case, an approval meant for migrations would also be active in an unrelated session that loads the hook, so she reviews its scope before moving anything.